**Combining arguments and AskUserQuestion in one slash command**

The interactive-commands reference, part of the command-development skill in the plugin-dev plugin of anthropics/claude-plugins-official, recommends using command arguments and the AskUserQuestion tool together in a single Claude Code slash command. Each input method has its own job. Arguments, the values supplied when the command is invoked, carry what the user already knows, such as a project name. AskUserQuestion, the tool that presents a question with labeled and described options while the command runs, handles complex choices that require explanation.